**Cost of one eval pass**

The cost of one pass is the price of running every eval case once, at one rep (repetition), against a Claude-powered app. Derive it from real numbers:

1. Open a recent results file, or do a small sample run if none exists.
2. Sum the `usage` fields across all cases, including judge calls if a model grades the eval.
3. Multiply the token totals by the per-token prices.

This figure feeds the total estimate for an eval hill-climb loop.